A secondhand-bike marketplace hosts sellers' photos and scanned service booklets at web addresses. Before asking Claude to draft a listing, the backend downloads each file, converts it to base64 text and embeds that text in the request. The developer wants to delete this conversion step.

URL source blocks make that possible. On February 27, 2025, the Claude Messages API added URL source blocks for images and PDFs. A source block tells the API where the content comes from, and the URL kind let developers reference an image or a PDF directly through a URL instead of base64-encoding it.

Both file types in this marketplace are covered: the photos as images and the booklets as PDFs. The Vision page documents the image case, and the PDF support page documents the PDF case.